**Am I right that the Automations.app transactional email plugin covers how emails get triggered, and not just their wording?**

You are right, going by the listing for "Transactional Email & Deliverability - Automations.app" in the Claude marketplace on claude.com. Alongside drafting, the listing says the plugin maps webhooks and product events to email templates. A webhook is an automated notification that one system sends to another when something happens, so the mapping settles which template answers which trigger. The listing also says the plugin prevents duplicate sends, meaning the same message going out more than once when it should go out a single time. Both capabilities are claims made in the plugin's listing.